The CLAUDE.md file of anthropics/claude-agent-sdk-python, the repository of the Claude Agent SDK for Python, ends its GitHub Actions hardening guidance with two rules for workflows. Each workflow's `permissions:` block is to be kept minimal. Tokens and environment variables are never to be printed in workflow logs.